Tomás runs a dependency-update bot on Kubernetes. He has pushed the proxy image, stored its certificate and key, and cleared old sandboxes. Now the agent server has to learn where the proxy lives and which sites it may contact.

This step is the server's side of `cma-egress`, the egress gateway for self-hosted Claude Managed Agents. He picks a free IPv4 address in the cluster's Service range. The `CLUSTER-IP` column of `kubectl get svc -A` shows addresses in that range. He adds this to `cma-server-values.yaml`, merging into any existing `server` block:

```yaml
egressGateway:
  enabled: true
  proxyAddress: 34.118.224.53:3128   # the address that you chose, and port 3128
server:
  config:
    egress:
      allowed_hostnames:
        - api.github.com
```

The host list takes exact public hostnames without wildcards. Then he applies it:

```bash
helm upgrade cma-server kubernetes/server/chart --namespace cma-server -f cma-server-values.yaml --wait
```